**After the switch: what happens to the previous secret**

Your agent now reaches the tickets MCP server with a token its server obtains, and the vault credential it used before is still around. Two actions finish the move in self-hosted Claude Managed Agents: have the issuer of the previous secret revoke it, once it has no remaining users, and delete the old credential outright. Choosing archive for it may keep the secret in storage. This cleanup applies whenever a `wag` credential, from workload authorization grants (beta), takes another credential's place.